Seconds after approving the changes, Malik realizes he started the installer in the billing repository instead of the docs site. He is tempted to close the terminal window, but then he would not know what had been written.

Pressing Esc in Claude Code is the way to stop `/install-github-app`, the quick setup for the Claude Code GitHub Action, partway through. Claude Code finishes any change it is already writing to the repository and does not start new ones. Because earlier steps may have completed, Malik should read the closing message. It lists what already happened in the repository, such as a pushed branch or a saved secret. With that list he knows what exists in the billing repository and can decide what to remove before running `claude` and `/install-github-app` in the docs site.